**Q: We sign in to the Claude apps gateway through Okta, and the tokens arrive without email or groups. What setting am I missing?**

Check which issuer you pointed the gateway at. If it is the Okta org server, its id_tokens (the identity tokens issued at sign-in) can omit email and groups. For that issuer the Claude apps gateway requires `userinfo_fallback: true` in the `oidc` section of `gateway.yaml`. With it set, the gateway fills in the missing email and groups from the `/userinfo` endpoint.

```yaml
oidc:
  issuer: https://example.okta.com
  client_id: 0oa1example2
  client_secret: ${OIDC_CLIENT_SECRET}
  userinfo_fallback: true
```

Groups have a further condition: Okta emits them only when the `groups` scope is requested and the Okta app's groups claim filter allows them.